**How Writes Behave Across Organization Endpoints: A Comparison**

Several `POST` endpoints in the Claude beta API change organization resources, and they treat existing data in different ways.

| Resource | Path | What the write does |
|---|---|---|
| Organization webhook endpoint | `/v1/organizations/webhooks/{webhook_endpoint_id}` | Changes only the fields sent |
| A project's tags | `/v1/organizations/apps/projects/{claude_project_id}/tags` | Merges set or removed tags into the existing ones |
| Claude Code managed settings configuration | `/v1/organizations/claude_code/managed_settings/configuration` | Changes the mode, the RBAC Group order, or both, atomically |
| One RBAC Group's managed settings | `/v1/organizations/claude_code/managed_settings/rbac_groups/{rbac_group_id}` | Creates or replaces the settings |
| Claude Tag Slack channel | `/v1/organizations/claude_tag/slack_channels` | Sets the channel up, then applies `settings` separately |

Webhook updates and project tag updates both leave unmentioned data alone: a tag key absent from the request keeps its value. An RBAC (role-based access control) Group's settings are created or replaced instead.

The configuration endpoint and the Slack endpoint differ in how many steps they take. Mode and group order change in one atomic write. Slack setup takes two steps, with `settings` applied as an update applies them. If that second step is refused, the response is the refusal, the channel remains set up with all settings unset, and `details.slack_channel_id` in the error carries its identifier.

`GET` on each of the first four paths reads the current state. `DELETE` removes a webhook endpoint, and on a group's path it deletes the settings and takes the group out of `rbac_group_order`. Webhook endpoints are created with `POST` and listed with `GET` on `/v1/organizations/webhooks`.